Whether a document reaches the prospect decides whether it gets a compliance review during intake in the Claude for Financial Advisors plugin from Anthropic. According to the plugin's prospect-intake skill, material written for prospects is covered by the marketing/antifraud rules that cover client communications. Two outputs meet that description, the Prospect Summary (A) and the What-to-Expect Memo (C), so Claude is told to run /compliance on both. The Analyst Handoff (B) is left out of the review because it is internal and not prospect-facing. This review is the skill's Step 4.